Sending a message in Anthropic's minimal Claude Agent SDK chat demo happens over a WebSocket. The client transmits an object with the type `chat`, and it can subscribe to a chat with an object of type `subscribe`:

```
{ type: "chat", chatId: string, content: string }
{ type: "subscribe", chatId: string }
```

Both are sent to `ws://localhost:3001/ws`, on the same port as the backend server. They are the two client-to-server message types of Simple Chat App in the GitHub repository anthropics/claude-agent-sdk-demos.